An artifact in Claude Cowork gives a published prototype a single link that every reviewer and test participant can use, replacing an emailed file that goes stale. Ask Cowork for one with a prompt like this:

```
Publish that prototype as an artifact. Add a small "v2, v3" version stamp in the corner.
```

To refresh the artifact, re-run the skill that builds the prototype, such as a customized `/design-handoff`, or schedule that skill.